**Anything from the 5.2 or 5.6 versions on Amazon Bedrock's list for Claude's classifier refusals? I mean Bedrock itself, without the runtime label.**

None. Amazon Bedrock's Messages API list has eight entries: Claude Fable 5.1, Claude Fable 5, Claude Mythos 5.1, Claude Mythos 5, Claude Opus 5.5, Claude Opus 5, Claude Sonnet 5.5 and Claude Haiku 5.5. With these models a safety classifier can decline a request, and the response then has `stop_reason` set to `refusal` with an HTTP status of 200. Claude Fable 5.2, Claude Mythos 5.2, Claude Opus 5.6 and Claude Sonnet 5.6 are on the separate list for Amazon Bedrock (bedrock-runtime).